**Q: API keys work for every Claude model in Microsoft Foundry, right? I was about to wire one up for a Mythos model.**

Change course for that one: use Microsoft Entra ID tokens for Claude Mythos models in Microsoft Foundry.

Claude in Microsoft Foundry supports two ways to authenticate, API keys and Entra ID tokens. An Entra ID token travels in the `Authorization: Bearer {TOKEN}` header, after you enable Entra ID authentication for your Foundry resource. The endpoint format is shared by both methods:

```
https://{resource}.services.ai.azure.com/anthropic/v1/*
```

Here `{resource}` is the name of your Foundry resource.